# Configuration review: a wildcard in `allowedEgressHosts`

**Product:** Chat in Claude Desktop on third-party (3P), version 2.42304.0 or later.

**Proposed change:** put `"*"` in `allowedEgressHosts` so that web fetch in Chat can open any page and `pip install` stops failing.

**Comment 1: the list has two consumers.** Web fetch uses `allowedEgressHosts`, and so does the advanced file analysis sandbox, where Claude runs code on attachments. A host added for web fetch is opened to sandbox commands as well. The exception is an entry that opens the host to web fetch alone.

**Comment 2: the wildcard switches filtering off.** While `"*"` is in the list, the sandbox does no network filtering, and commands can connect to any host.

**Comment 3: nobody is asked by default.** Sandbox commands run without an approval prompt unless an admin changes that. A command is able to upload whatever the sandbox can read to a listed host, and to run what it downloads from one. With the wildcard, that means any host.

**Comment 4: pip needs far less.** List the hosts of the default index, `pypi.org` and `files.pythonhosted.org`. One entry that opens the sites of common package managers is also available. Comment 3 still applies to these hosts.

**Comment 5: if only web fetch matters, drop the shell.** Adding `"Bash"` to `disabledBuiltinTools` keeps web fetch and turns sandbox commands off. The cost reaches beyond Chat: Claude then can't run commands with its shell tool in tasks or Code sessions either, and that includes tasks that users start from the home screen.

**Requested change:** replace `"*"` with named hosts.